Claude Opus 5.5, asked in an Anthropic demo to test four leadership theories about slowed growth at a hypothetical retail company, found that the data supported none of them, though one couldn't be fully ruled out. It then proposed an explanation that nobody had raised: new stores had opened too close to existing ones and were drawing sales away from them. Claude backed this with a regression of the sales impact against the distance to a new store.